**A value shown once when an Inference hooks endpoint is first saved**

Right after a Claude Enterprise organization saves its Inference hooks endpoint for the first time, claude.ai displays a newly generated value that will never be displayed again. If it is lost, rotation is the only option, since no retrieval exists. The organization's AI security server, which returns the verdicts, needs this value to check the signature on all requests that reach it, and that includes the one sent by **Test connection**. The value is the webhook signing secret.